Mei is a software architect sketching a desktop meeting app in which unprocessed data from the meeting will be sent on to another component. She asks what protection that path needs before the design is approved. For apps built on the Zoom Meeting SDK for Electron, the setup guide in the Zoom plugin (in Anthropic's knowledge-work-plugins GitHub repository) includes this line in its security baseline: "Gate any raw data transport with encryption and access controls."

Two measures are named together, so Mei's design needs both: the data is encrypted, and access to it is controlled. The word "any" makes the rule apply to every raw data transport in the integration. It sits beside two other baseline items, keeping the SDK secret off the client and validating IPC boundaries between the renderer and main process.